**Q: I believe Claude Code's Agent tool will accept "Code Reviewer" for an agent named `code-reviewer`. Correct? Separately, will it tell me if a plugin's folder isn't being loaded?**

A: Correct, as of Claude Code 2.1.140. That release made matching on the Agent tool's `subagent_type` value case- and separator-insensitive, so `"Code Reviewer"` resolves to `code-reviewer`.

It also added a warning for one specific plugin situation: a default component folder, such as `commands/`, being silently ignored because the plugin's `plugin.json` sets the matching key. The warning appears in `/doctor`, in `claude plugin list`, and in `/plugin`.